An employment lawyer at a design studio wants to engage a freelance illustrator for a product launch. A one-paragraph verdict would not show her which parts of the plan are weak, so she wants the analysis broken down.

The worker-classification skill in the employment-legal plugin of Anthropic's claude-for-legal GitHub repository handles this. She runs `/employment-legal:worker-classification` and describes the proposed engagement. In Step 3, the skill instructs Claude to take each classification test it researched for the jurisdiction, apply it to the facts gathered at intake, and score every factor or prong explicitly. Summarizing is ruled out because, in the skill's words, "The attorney needs to see which factors are clean and which are problems."

The skill supplies a layout for the scoring, but the factors themselves must come from the researched test, not from the skill file.